"Give Claude more room, sooner" is one of three lessons in Shahboz Ibragimov's October 16, 2026 post about his Nakama fleet on Claude Managed Agents. At first the Anthropic Japan business development representative kept doing tasks he assumed needed him: updating the knowledge base and editing each agent's instructions by hand. Both worked fine once he let go. The agents came to write what they learn into the knowledge base themselves, and the coordinator agent updated the other agents' instructions when he asked in plain English.